**First time hearing of "automatic caching" in Claude's Messages API. How much setup is it, and what gets cached?**

Setup is one field. Automatic caching launched for the Messages API on February 19, 2026, and it was turned on by adding a single `cache_control` field to the request body. No manual breakpoint management was required.

Once enabled, the system cached the last cacheable block of the request on its own. As a conversation grew, it moved the cache point forward, so a chat application didn't have to reposition anything from turn to turn. At launch the feature was available on the Claude API and Microsoft Foundry.